**Q: Claude keeps opening with "Here's the data you asked for:" before the part I need. I've asked nicely in the prompt. Does the Claude API have something stronger?**

Yes: structured outputs. A prompt describes the output shape you want, while structured outputs enforce it with a schema. Use the feature wherever a free-text answer would come with a preamble or need parsing. Dropping the preamble also saves time, since output tokens are written one at a time.

Plan for two costs. A new or changed schema pays a one-time wait while it compiles, and changing the format mid-conversation invalidates the prompt cache. Check current availability and parameters in the structured outputs documentation, and confirm on your eval that the schema keeps the content the task needs.